**Workspace resolution in Enterprise Managed Auth**

Workspace resolution is the first step when a connector's authorization server handles an identity assertion, the signed JWT in Enterprise Managed Auth (Claude Team and Enterprise plans). A workspace is the customer's tenant in the developer's product, and the server must settle on exactly one. If the server uses tenant IDs and the assertion includes `aud_tenant`, the workspace is the one that claim names. Otherwise it is the workspace that registered the assertion's `iss`. On that second path, the server rejects the assertion when no workspace, or more than one, registered the issuer.